# Margin notes on a draft plan: "Refresh the MCP tunnel CA"

A colleague drafted four lines for replacing the certificate authority (CA) of a Claude Enterprise MCP tunnel. The reviewer's notes follow each one.

> All installs will use "Replace the CA that setup created".

Only those deployed with no certificate qualify: neither `caSecret` nor `serverCertSecret` in the Helm values, or `--register-ca` on the Docker Compose `setup` service. `caSecret` or `--ca-dir` signals a supplied CA and key, handled by "Replace your own CA". `serverCertSecret`, or no such flag on the Compose service, signals a supplied server certificate, handled by "Replace the CA of your server certificate". Our `kubectl apply` and Kustomize installs all belong to that last procedure and use the Helm steps.

> Rerun setup to generate a fresh CA.

Setup keeps a stored CA when it runs again. The old one has to be deleted first, in the cluster or on the first host.

> Delete the CA on Monday, run setup on Tuesday.

Setup must follow immediately. There is no undo, and nothing can renew the server certificate until setup passes. Add a gate as well: no deletion until the tunnel has room for a new CA.

> Configuration is assumed unchanged.

Verify it before deleting, and correct differences.

- **Helm** (`values.yaml`, or the Application on Argo CD): `tunnel.domain` is set, `setupTokenSecret` naming the `tunnel-setup` Secret is the only entry in `certificates`, and `setup.skip` isn't `true`.
- **Docker Compose:** `.env` and the `setup` service match the reference deployment. The allowed differences are our own values, forward proxy lines and a `COMPOSE_PROJECT_NAME` line.